**Should I auto-correct near-miss tool calls from Claude Sonnet 5.5, or bounce them back to the model?**

Either approach works for the occasional call with wrong letter case or a slightly renamed parameter. The first is to accept the call when the match is unambiguous: if Claude Sonnet 5.5 calls `bash` and the only tool that fits is `Bash`, run `Bash`. The second is to return a `tool_result`, the block that carries a tool's outcome back to the model, with `is_error: true` and a message that states the exact expected name. After that error, Claude Sonnet 5.5 usually corrects the call on its next turn. Accepting the call is an option only when the match leaves no doubt about which tool or parameter was meant.